**Q: We're a referral site with no cart at all. How do we stop the commerce-agents shopping agent from offering cart tools?**

Turn off the config switch for it. In `anthropics/commerce-agents`, when a business lacks a system entirely, the `/scaffold-commerce-agent` rules call the system absent and its switch goes off. `ShoppingAgentConfig` has `enable_cart`, `enable_orders`, `enable_policies` and `enable_fulfillment`. `MerchantAgentConfig` has `enable_listing_edits`, `enable_inventory`, `enable_pricing` and `enable_campaigns`. Switching one off removes that system's tools and prompt lines on every path. The matching backend method raises `NotImplementedError` so that nothing calls it by accident. For a missing cart, the switch is `enable_cart`.